**Reaching enough resolution with few or many inputs**

A developer who has only a modest number of good examples for a Claude-powered application can still detect a given score change by running each example more times. Someone with plenty of examples can use fifty or more and set aside a random held-out slice. The pass-rate noise estimate `1/sqrt(n·reps)` depends on the product of case count `n` and repetitions `reps`, so these are two routes to equal resolution when hill-climbing (iterating against the eval).